**Where `apiKeyHelper`, `ANTHROPIC_API_KEY`, and `ANTHROPIC_AUTH_TOKEN` apply**

`apiKeyHelper` (a setting that runs a script returning an API key) and the environment variables `ANTHROPIC_API_KEY` and `ANTHROPIC_AUTH_TOKEN` take effect in the Claude Code CLI and in the surfaces that wrap it, including the VS Code extension, the Agent SDK, and GitHub Actions. Claude Desktop and cloud sessions neither call the helper nor read the two variables; they authenticate with OAuth. The exception is a desktop session running a third-party inference configuration, which uses that configuration's credential.